**I heard my Max subscription comes with API credits. Great, I was hoping to use them for Claude Code once I hit my limits. How do I get them?**

The credits exist, but they won't work for that purpose. Claude Max, Ultra, and Team plans include monthly credits for the Claude API, and you claim them by linking a Claude Console organization to your plan.

These monthly API credits can't be used in Claude Code or in the Claude apps, and that restriction includes extra usage. They also can't pay for Claude usage in third-party apps that's billed through linked billing. This differs from credits you purchase in the Console, which do cover Claude Code along with API access and the playground.